**Q: I got `l7_bypass_credentialed` back on an OpenShell proposal for git. What is it telling me?**

It says the proposal would let a binary that OpenShell's L7 (application-layer) proxy cannot inspect reach a host where a sandbox credential is in scope. NVIDIA OpenShell's policy advisor guide (v0.1.2) lists `/usr/bin/git`, `/usr/lib/git-core/git-remote-http`, `/usr/bin/ssh` and `/usr/bin/nc` as binaries whose wire protocols fall into this group. Wire protocols that are opaque to L7 are unbounded by L7 scoping, so the reviewer must decide whether to trust the binary with the credential. The finding comes from the prover, the gateway's check on proposed policy changes, and it blocks auto-approval.